One rep at a staffing firm has built a handy Claude routine for her daily work, and her manager notices that the rest of the team has no access to it. He wants a way to spread the good ones and a rule for choosing them. In his August 7, 2026 article on how Anthropic's business development team uses Claude, Anthropic business development rep John Albert advises sharing skills across the team. The skills in his article are workflows set up in Claude, such as one that drafts inbox replies. His team keeps its most-used skills in a shared plugin. The test for inclusion is actual use: the team promotes a skill to the plugin once it establishes that reps use it consistently in their daily work.